**Testing note: token-count snapshots for Claude prompts belong to one model**

Some teams record a prompt's token count in their test suite to catch accidental growth. The count comes from the Claude API's `messages/count_tokens` method, which estimates input tokens before sending. A fixture for a multi-turn conversation with thinking on Claude Opus 5.6 looks like this in the Python SDK:

```python
import anthropic

client = anthropic.Anthropic()

question = {"role": "user", "content": "Are there an infinite number of prime numbers such that n mod 4 == 3?"}
answer = {
    "role": "assistant",
    "content": [
        {
            "type": "thinking",
            "thinking": "This is a nice number theory question. Let's think about it step by step...",
            "signature": "EuYBCkQYAiJAgCs1le6/Pol5Z4/JMomVOouGrWdhYNsH3ukzUECbB6iWrSQtsQuRHJID6lWV...",
        },
        {"type": "text", "text": "Yes, there are infinitely many prime numbers p such that p mod 4 = 3..."},
    ],
}
follow_up = {"role": "user", "content": "Can you write a formal proof?"}

response = client.messages.count_tokens(
    model="claude-opus-5-6",
    thinking={"type": "adaptive"},
    messages=[question, answer, follow_up],
)
print(response.json())
```

The assistant turn pairs a `thinking` block, carrying `thinking` and `signature`, with a `text` block. A result such as `{ "input_tokens": 88 }` is what the suite saves, labeled with `claude-opus-5-6`.

The label matters most during a migration. Suppose older snapshots in the suite were measured on a model before Claude Opus 4.7, and the product is moving to Claude Fable 5, 5.1 or 5.2, or to Claude Mythos 5, 5.1 or 5.2. Those snapshots should not feed cost estimates or checks of context window fit. On these six models, usage and billing follow the tokenizer introduced with Claude Opus 4.7, whose counts are roughly 30 percent higher than on the older models, with the exact gap depending on the content. A suite that keeps the old values understates the tokens that will be billed.

The fix is to regenerate each snapshot with the planned `model` ID, for example `"claude-fable-5-2"`.